**How much a Claude model can hold at once**

Roughly three copies of Moby-Dick add up to a million tokens, and that was the most the flagship Claude models could hold at the time Claude Academy's tutorial on context was written. The amount is large, but it is a ceiling: a language model can't take in unlimited context. This maximum size is called the context window.